**Rust SDK, Claude Code managed settings configuration: read and write calls? Does the write use PUT?**

The write is a `POST`, not a `PUT`. In the Anthropic Rust SDK, the beta resource `client.beta().organization().claude_code().managed_settings().configuration()` has two methods, and both target `/v1/organizations/claude_code/managed_settings/configuration`, a path with no ID in it.

Reading is `retrieve(ConfigurationRetrieveParams)`, which sends `GET`. Writing is `update(ConfigurationUpdateParams)`, which sends `POST`. Awaiting either method produces a `BetaClaudeCodeManagedSettingsConfiguration`, so code that handles the result of a read can also handle the result of an update.